Omar is designing his own guidance package for Claude Code and worries that a large body of material would all have to be read at once. He looks at how an existing toolkit arranges its content on slash commands.

The plugin-dev command-development skill uses progressive disclosure, an arrangement of content in layers from core material to detail. It has three layers. SKILL.md, at ~2,470 words, holds core concepts, common patterns and a plugin features overview. The references, ~13,500 words in total, hold detailed specifications. The examples, ~6,000 words in total, are complete working commands in simple-commands.md and plugin-commands.md. Claude loads the references and examples as needed based on the task. Most of the skill's words therefore sit outside the core file, in material that comes in when a task calls for it.